**Q: Mute button for Zoom Video SDK in Vue: which calls?**

Three methods on the media stream do the job in the Vue 3 example from the Zoom plugin for Claude (anthropics/knowledge-work-plugins). The component first asks `isAudioMuted()` for the current state. If audio is muted it awaits `unmuteAudio()`, and if not it awaits `muteAudio()`. The `stream` ref holds the result of `client.getMediaStream()`, obtained after joining, and the function returns early while that ref is empty. The template binds it with `<button @click="toggleMute">Toggle Mute</button>`.

```typescript
const toggleMute = async () => {
  if (!stream.value) return;
  const muted = stream.value.isAudioMuted();
  if (muted) {
    await stream.value.unmuteAudio();
  } else {
    await stream.value.muteAudio();
  }
};
```